**Safety Case and Transcript storage** is a workspace setting in Enterprise Frontier Safeguards (EFS, in beta) that sets where Anthropic sends Safety Cases and Transcripts, the readable copies of prompts and responses. Whether you need it depends on the platform. It is optional on Claude Platform. EFS requires it on Claude Platform on AWS and on Claude Models on Google Cloud (Anthropic managed).